A graduate student wants to map relationships among researchers mentioned in a set of papers, but he has put the project off because he assumes he must first stand up a graph database. He doesn't need one to start. The Python pipeline in the Claude Cookbook guide "Knowledge graph construction with Claude" runs entirely in memory, with no database at all. Its setup imports the networkx library:

```python
import networkx as nx
```

He can extract entities and relations with Claude, merge duplicate names and query the graph from a single script. If the collection later outgrows memory and he needs to scale, the same techniques transfer directly to Neo4j, Neptune or a Postgres adjacency table.